**Q: Does Anthropic's DPA include SCCs? We use Claude for Work.**

Yes. Anthropic's Data Processing Addendum (DPA) comes with Standard Contractual Clauses (SCCs), and the DPA together with those SCCs is automatically incorporated into Anthropic's Commercial Terms of Service. When you accept the Commercial Terms of Service, you also accept the DPA.

This answer concerns Anthropic's commercial products, of which Claude for Work and the Claude API are examples. Consumer products such as Claude Free and Claude Pro are addressed separately. Also check how you reach Claude: any use through a third-party platform or service provider is governed by the third-party platform's terms of service.